A veterinary clinic's scheduling assistant, running on Claude Sonnet 5, checks each vet's calendar with a separate lookup, then checks room availability, then checks again before booking. The developer has started writing code to merge these lookups by hand.

The effort parameter on the Claude Messages API is worth trying first. Effort sets how many tokens Claude spends on a response, and it covers the tool calls themselves as well as the explanations around them. On models that support it, Claude Sonnet 5 included, lower levels tend to produce fewer tool calls and to combine several operations into one call. Higher levels might produce more calls.

Claude Sonnet 5 defaults to `high` on the Claude API, so the developer steps down by adding this Python SDK argument to `client.messages.create`:

```python
output_config={"effort": "medium"}
```

These are tendencies, so the call count is not guaranteed, and lower effort gives up some capability.